A 400 from a Claude API request in which every tool has `defer_loading: true` can be avoided by leaving one tool non-deferred, and a tool search tool is enough. An all-deferred `tools` array is accepted in just one situation, and there the first tool defined by value (with its full definition in a system message) causes one full cache miss. That situation requires a `tool_addition` block in `messages` together with the beta header `inline-tools-2026-09-15`.